A bug-triage bot for a mobile game drafts first impressions on Claude Haiku 5.5, then lets an on-call engineer pick a different model from a dropdown. The developer wants the dropdown to show only choices that can build on the reasoning so far.

That reasoning is stored in thinking blocks, and a model uses a block only if it reads blocks from the producing model. Exactly six other models read Claude Haiku 5.5's blocks:

- Claude Opus 5.5 and Claude Opus 5.6
- Claude Sonnet 5.5 and Claude Sonnet 5.6
- Claude Fable 5.2 and Claude Mythos 5.2

Any other choice, such as Claude Opus 5 or Claude Fable 5.1, still gets a 200, but the blocks are dropped for that request as `model_binding_mismatch`. Claude Haiku 5.5's blocks also work only in the account that produced them or one linked to it.